An engineering director keeps hearing that the company is "not compliant" with a new rule, but nobody tells him how far off it is or whether the fix lands on his team. He wants the same facts for every requirement.

The diff step of the reg-gap-analysis skill, in the privacy-legal plugin of Anthropic's claude-for-legal repository, records six things per requirement: what the regulation says, what the company currently does, the gap, what is missing, the effort to close it, and the risk of non-compliance (regulatory penalty range, enforcement likelihood, reputational). Two of the fields use fixed choices:

```markdown
**Gap:** [None | Partial | Full]

**Effort to close:** [Policy update only | Product change | Vendor renegotiation |
New process]
```

The director can scan for "Product change" to find the items that involve his team, and read the missing piece for each partial or full gap.